Voice dictation, plan usage bars, and the ability to resume cloud sessions all depend on a claude.ai account. If such features aren't available in the Claude Code extension for VS Code, check how the extension connects to Claude. Features that require a claude.ai account don't work when it runs on a third-party provider: Microsoft Foundry, Amazon Bedrock, or Google Cloud's Agent Platform.